**Code review: an agent loop with web search**

This Python code calls the Claude Messages API with the web search server tool, a tool that the API runs itself. It does not enable the Resumable Messages beta. The submitted branch read:

```python
if response.stop_reason == "pause_turn":
    messages = [
        {"role": "user", "content": "Search for latest AI news"},
        {"role": "assistant", "content": response.content},
        {"role": "user", "content": "Please continue"},
    ]
    continuation = client.messages.create(
        model="claude-opus-5-6",
        max_tokens=4096,
        messages=messages,
    )
```

Having the branch at all is correct, since every agent loop that uses server tools should handle `pause_turn`. Two things need fixing. The trailing user message has to go, because a paused turn is continued with the `assistant` message in last position. The `tools` argument also went missing, and it must match the first request. The corrected version is:

```python
if response.stop_reason == "pause_turn":
    messages = [
        {"role": "user", "content": "Search for latest AI news"},
        {"role": "assistant", "content": response.content},
    ]
    continuation = client.messages.create(
        model="claude-opus-5-6",
        max_tokens=4096,
        messages=messages,
        tools=[{"type": "web_search_20250305", "name": "web_search"}],
    )
```

The author asked whether this branch should also execute client tools, the ones our code runs. It should not. A stop to call a client tool always reports `tool_use`, so that logic belongs in a different branch.

The review also found no check for refusals. When Claude declines to generate a response, safety classifiers return `stop_reason: "refusal"` in an ordinary HTTP 200 response. An error handler will not catch it, so the loop needs an explicit test:

```python
if response.stop_reason == "refusal":
    print("Claude was unable to process this request")
```